**Reviewing pull requests for bugs and vulnerabilities with Claude Code**

Once code reaches a pull request, a team may want several agents to check it for correctness problems and security flaws while taking the whole codebase into account. Claude Code provides this through Code Review, for organizations on a Team or Enterprise plan. It is the pull-request step in a typical security stack, next to in-session review, on-demand scans and CI scanners.